Before choosing where Claude may use a sensitive credential in Slack, consider who could reach it. In a channel, the members can use it by working through Claude. Across a workspace, it becomes available in public channels as well as private ones. The object that carries such access in Claude Tag is the Bundle, a named set of access, and a sensitive Bundle should be attached to private channels and nowhere else. The Claude Tag API for attaching Bundles is in beta and restricted to Claude Enterprise organizations.